**Q: We have a "reload plugins" button in our host app, and people click it while the agent is in the middle of work. Can the SDK turn the reload down at those times?**

It can. Version 0.3.325 of the Claude Agent SDK for TypeScript added `refuseIfBusy` to `Query.reloadPlugins()`. A host, meaning the application that runs the session through the SDK, uses it to have a plugin reload refused while the session is busy. For your button, use `refuseIfBusy` when calling `Query.reloadPlugins()`, and handle the refusal, for example by telling the user to try again once the session is no longer busy. The feature needs 0.3.325 or a later version of the TypeScript SDK.